A technical writer wants dozens of agents to fix outdated terminology across a documentation repository. Before starting, she wonders whether she must grant file access to each worker one by one, and whether their edits will wait for her approval.

With a Claude Code dynamic workflow, one configuration covers them all. A dynamic workflow is a JavaScript script, written by Claude, that spawns subagents. Those subagents run in `acceptEdits` mode and inherit the `allowed_tools` allowlist configured for the Agent SDK session. In Python she lists what the workers need, plus the `Workflow` tool that launches the run:

```python
options = ClaudeAgentOptions(
    cwd="docs_repo",
    allowed_tools=["Read", "Write", "Edit", "Glob", "Grep", "Workflow"],
    permission_mode="acceptEdits",
)
```

The SDK shows no interactive prompts. Non-interactive runs auto-allow read-only commands outside the list and deny the rest. She needs Claude Code v2.1.154 or later, or `claude-agent-sdk` 0.2.90 or later, which bundles a compatible CLI.